**Q: Setting up folders for the MCP tunnel Compose deployment on Claude Platform. The containers run as root anyway, so ownership doesn't matter, right?**

It matters, because the tunnel containers run as the non-root UID `65532`, and that user needs write access to `data/`. In the programmatic-access install of MCP tunnels (research preview), prepare the deployment directory like this:

```bash
mkdir -p mcp-tunnel/{config,data}
cd mcp-tunnel
sudo chown 65532:65532 data
```

The first command creates `config/` and `data/` inside `mcp-tunnel/`, the second moves you into the deployment directory, and the third hands `data/` to the UID and group that the containers use. Only `data/` gets the ownership change.